When a customer cannot tell which other companies will get access to its data through a vendor, the legal finding is "Subprocessor list not disclosed." If the vendor has no obligation to defend the customer against a lawsuit claiming the tool infringes someone's patent, the finding is "No IP indemnity." A business stakeholder is meant to read the plain versions rather than the legal labels, and the table matching them up is in `stakeholder-summary`, a skill of the commercial-legal plugin in Anthropic's claude-for-legal repository.